**If I turn off parallel calls, will Claude always have to use a tool?**

I'm new to the Claude API. My chatbot should use no more than one tool per reply, but it should still be able to answer "hello" normally.

**Answer:** It can. Keep the `tool_choice` type at `auto`, which is the default, and set `disable_parallel_tool_use: true` inside that object:

```json
{"type": "auto", "disable_parallel_tool_use": true}
```

With this combination, Claude calls at most one tool in each response. "At most one" includes zero, so Claude remains free to reply in plain text without calling any tool. The setting caps the number of calls and doesn't force one.